**Standups Versus Polls in the Geekbot Integration for Claude**

"Run standups and polls" is the tagline of Geekbot's entry in the Claude marketplace (claude.com/marketplace/plugins/geekbot), and its two nouns mark the two kinds of work compared here. According to the listing, Geekbot is a Slack and Microsoft Teams assistant that helps remote and hybrid teams with automation. Users can run async standups, team updates, check-ins, polls and surveys, and receive progress summaries in either chat platform.

On the standup side, the listing says Geekbot helps automate standups, daily updates, team check-ins and status reports. On the poll side, it claims support for any kind of polls or surveys and cites employee feedback, developer pulse and leadership trust as examples.

The tools, meaning the named operations available to Claude, divide along the same line:

| Action in the tool name | Standups and reports | Polls |
|---|---|---|
| Create or post | `create_standup`, `post_report` | `create_poll` |
| List | `list_standups`, `list_reports` | `list_polls` |
| Get participation | `get_standup_participation` | `get_poll_participation` |
| Get results | none listed | `get_poll_results` |
| Edit | `edit_report` | none listed |
| Delete | `delete_report` | none listed |

Standups and reports account for seven tools, while polls account for four. Both groups have a participation tool. The edit and delete tools in the standup group are named for reports, and the poll group has a results tool with no same-named counterpart for standups.